A three-paragraph correction for an agent that writes knitting patterns went out one line early, because its developer pressed Enter to break the paragraph. She now wants to know what each keystroke actually sends.

In the terminal view of `ant beta:sessions connect` (`ant` CLI 1.32.0 or later), her actions become events on the Claude Managed Agents session:

| Action | Event sent |
| --- | --- |
| Enter | `user.message`, containing the typed input |
| Esc, while the agent is running | `user.interrupt` |
| Answering the **Allow tool call?** approval prompt | `user.tool_confirmation` |

Enter submits the input, which explains the half-sent correction. To compose a message that spans several lines, she presses Alt+Enter or Ctrl+J at each break; either one starts a new line without sending. A final Enter then delivers the whole text to the session as a `user.message` event.